PubMed, Jupyter, R, a cluster terminal, scientific data renderers, spreadsheets, and more: a biologist's tools are scattered across all of these, while a single day's work runs through literature, experiment design, data wrangling, analysis, figures, and writing. Anthropic uses this description of fragmented tooling, in the foreword of its product guide, to state the problem that its beta application Claude Science addresses.